To see, from a Terraform configuration, which spend limit actually applies to each member of an Anthropic organization and how much that member has spent, read the rows of a read-only list called `items`. That list comes from the data source `anthropic_effective_spend_limits`. It ships in the public-beta Anthropic Terraform provider, whose only official source address is `anthropics/anthropic`.

```hcl
data "anthropic_effective_spend_limits" "report" {}

output "spend_rows" {
  value = data.anthropic_effective_spend_limits.report.items
}
```